**I'm new to this API. How do I limit the user activity results to a couple of teams, and what happens if I add several filters?**

Use `filter[]` on the Claude API's beta List User Activity endpoint, `GET /v1/organizations/analytics/users` (Claude Enterprise, `read:analytics` key). Each entry has the form `dimension:value`, and three dimensions are supported here: `project_id`, `rbac_group_id` (an RBAC, or role-based access control, group) and `user_id`.

```
filter[]=rbac_group_id:{id1}&filter[]=rbac_group_id:{id2}&filter[]=user_id:{id3}
```

Repeated entries in one dimension are combined with OR, and different dimensions are combined with AND. The example matches that one user, provided they held either group. You can send at most 100 entries, and an unsupported dimension returns a 400. One combination is disallowed: `project_id` can't be used with an `rbac_group_id` filter or with `group_by[]`.